A freelance technical writer reads about asking Claude where her time went last quarter and wants to try it today. She has not signed up for anything yet and wonders what has to be in place first.

The Find Your Great connector on the Claude marketplace has two prerequisites. The first is a Find Your Great account. The second is at least one connected work integration, meaning a link between Find Your Great and a place where work happens; the product connects to Slack, GitHub, Linear and meetings. The reason is that the connector's tools read the activity those integrations capture, so an account alone is not enough. One integration meets the minimum. Once the writer has an account and has connected, say, GitHub, she meets the requirements to ask, "Where did my time actually go last quarter?"